Each salesperson using Arjun's Model Context Protocol (MCP) server reads a resource showing their own open deals, and managers see a longer tool list than new hires. Arjun still wants repeated reads to be quick, without one person's stored answer reaching a colleague.

The MCP specification, version 2026-07-28, provides `cacheScope: "private"` for this. It marks a response as holding private data not meant to be shared between callers. A cached copy may be reused within the same authorization context, but caches must not be shared across authorization contexts; a different access token requires a different cache. The value fits `resources/read` results that depend on the authenticated user and filtered list results that vary per user, which covers both of Arjun's cases.

```json
{ "ttlMs": 300000, "cacheScope": "private" }
```